Docker Compose operators have an extra task when disabling risk detection, the feature that reviews agents, on a self-hosted Claude Managed Agents server. The usual change is `serve: false` under `risk_detection` in the settings file, made after resuming any paused agents that should run again. However, one line in `.env` overrides the settings file if it is present. Look for `CMA_RISK_DETECTION__SERVE`, delete that line, and then follow the Docker Compose restart step.